Leila leads a mobile team whose company reaches Claude through Amazon Bedrock. She wants to know whether Claude can kick off a review of the team's changes by itself on their setup, or whether someone always has to type the command.

Starting with Claude Code 2.1.246, Claude can also start `/code-review` on its own on Bedrock. The release extended this to a list of setups: Bedrock, Vertex AI and Foundry, sessions that go through the Claude apps gateway, and sessions where telemetry or non-essential traffic is disabled.

For Leila's team, updating to 2.1.246 is what brings the change. A colleague in another department who uses Vertex AI, or one who has turned off non-essential traffic, is covered by the same release.